Every customer of Hana's project-tracking service gets its own address, so the bakery chain and the architecture firm reach her MCP server at different subdomains. She has been wondering whether she must submit a separate entry to Claude for each of them.

She submits just one Anthropic directory listing with a URL pattern, a listing whose server address has a part that varies per tenant:

```text
{tenant}.mcp.example.com
```

When someone connects in Claude, that user enters their own URL. Hana should plan around three conditions. The listing can be published only once it has the **Verified** label. Choosing per-customer URLs limits the authentication options available to her server. And Claude doesn't transfer files for a listing that uses a URL pattern.